**Q: We signed a BAA with Anthropic for the Claude API back in early 2025. Now we're adding the HIPAA-ready Claude Enterprise plan, and I figure the same agreement covers it. Correct?**

It doesn't. A Business Associate Agreement (BAA) signed for Claude API usage before December 2, 2025 applies to API usage only and doesn't extend to the HIPAA-ready Enterprise plan. Since yours predates that cutoff, you'll need to sign a new BAA with your Anthropic account team to add Enterprise plan access.

Agreements signed after December 2, 2025 are different: a single BAA can cover both Claude API usage and the Enterprise plan.